**How many error checks does a Go tool run need?**

Two, for a run with a single tool. With the Anthropic Go SDK's beta tool runner, defining the tool yields an error value, and so does running the conversation. The step between them, creating the runner, has a single return value, so there is no `err` to assign.

```go
weatherTool, err := toolrunner.NewBetaToolFromJSONSchema(name, description, handler) // check err
runner := client.Beta.Messages.NewToolRunner(tools, params)                          // runner only
message, err := runner.RunToCompletion(ctx)                                          // check err
```

The calls that need checking are `toolrunner.NewBetaToolFromJSONSchema` and `runner.RunToCompletion`, while `client.Beta.Messages.NewToolRunner` hands back just the runner.